An insurance-quoting startup subscribed to Claude through the Anthropic-operated offering on Google Cloud. A new engineer finds sample code that constructs `AnthropicVertex`, sees that it also involves Claude and Google, and prepares to paste it in.

That client belongs to a different platform. Claude Models on Google Cloud (Anthropic managed) is not Google Vertex AI. Google operates Vertex AI, and Claude there is now called "Claude Models on Google Cloud (Google managed)", part of Google Cloud's Agent Platform. Vertex AI has its own endpoints, its own request format and its own feature set, and `AnthropicVertex` is its client.

The Anthropic-managed platform is run by Anthropic and uses the Claude API's request bodies and responses. For it, the engineer needs a client whose name contains `GoogleCloud`, such as `AnthropicGoogleCloud` in Python or TypeScript. These clients are in beta.